A robotics researcher named Tobias keeps several files in his project as links to a shared calibration folder. After a failed experiment he rolls back Claude's edits in Claude Code, sees a count of skipped paths, and finds that the linked files were left as they were. He wonders whether the rollback broke.

It worked as designed. Claude Code 2.1.216 (July 20, 2026) changed `/rewind`, the rollback command, so that it no longer restored or deleted files through symlinks or hard links at tracked paths. The same change made `/rewind` report how many paths it skipped. For Tobias, the count tells how many linked paths the rollback left untouched, so any earlier state he wants for those files has to be recovered by some means other than `/rewind`.